**Q: We've been through painful model migrations on my team, so I assume Praxis AI had to rebuild a lot when it moved to Claude. How bad was it?**

By CEO David James Clarke IV's account, there was little to do. Praxis AI had already developed what he called an LLM switcher, and the move came down to changing a default. In Anthropic's case study he recalled: "We developed an LLM switcher, and all we had to do was switch our default from OpenAI's GPT-4 to Claude 3.5 Sonnet and it worked like a charm." Praxis accessed Claude through the Amazon Bedrock API. The company had discovered Claude through the Amazon Web Services (AWS) Generative AI Accelerator program.